**`client.beta.files.list` with `scope_id`**

Called with `scope_id` set to a session's ID, `client.beta.files.list` in the Python SDK lists the files of that Claude Managed Agents session. The Files API is a separate feature in beta, so using `scope_id` also requires the Managed Agents beta header, `managed-agents-2026-04-01`, which is passed in `betas`.

```python
outputs = client.beta.files.list(scope_id=session.id, betas=["managed-agents-2026-04-01"])
for f in outputs.data:
    print(f.filename, f.size_bytes)
```